An IT administrator, Henrik, prepares laptops for developers who will scan their own projects for vulnerabilities. The fleet mixes Linux, macOS, and Windows, and he needs a list of what must be on each machine. He expects a long set of Python packages.

For the Claude Security plugin in Claude Code, the list is shorter. The plugin runs on Linux, macOS, or Windows. It needs Python 3.9 or later, available on the `PATH` under the name `python3`. Henrik checks each laptop from a shell:

```bash
python3 --version
```

A version below 3.9, or a command that isn't found, means the laptop doesn't meet the requirement yet. The plugin's tooling uses only the Python standard library, so Henrik has no extra packages to add. Developers also need Git for change scans and for turning findings into patches.